**Q: I'm reading the Claude Cookbook notebook on context engineering. Is `run_research_session` something I import from the Anthropic SDK to turn on memory?**

No. `run_research_session` is a Python helper that belongs to that notebook (published March 20, 2026), and so does `MemoryToolHandler`. The part that the Claude API provides is the memory tool, `memory_20250818`. This tool is client-side: Claude issues tool calls for memory operations, and your application executes them against storage that you implement. `MemoryToolHandler` is the notebook's file-backed implementation of the six commands: view, create, str_replace, insert, delete and rename. The first session of the memory demo creates a handler and passes it to the helper:

```python
memory = MemoryToolHandler()

memory_s1 = run_research_session(
    S1_TASK,
    memory_handler=memory,
    max_turns=15,
    label="memory/s1",
)
```

`S1_TASK` is the prompt string that asks the agent to compare four model organisms and save its findings.